# Release chronicle: the Anthropic PHP SDK from 0.55.0 to 0.59.0

Between 2026-10-06 and 2026-10-15, the Anthropic PHP SDK extended Managed Agents in three releases and then turned to Messages and spend limits. This account follows those threads in date order.

On 2026-10-06, version 0.55.0 added `url_sources` to the configuration of the Managed Agents `web_fetch` tool. Three days later, on 2026-10-09, version 0.57.0 made a broader addition to Managed Agents: workflows, multiagent configuration, and filtering of threads by status. Version 0.58.0 followed on 2026-10-14 and gave Managed Agents agents an `execution_identity`. A PHP project that uses all of these Managed Agents additions needs at least 0.58.0.

The next day, 2026-10-15, version 0.59.0 served two different audiences. Developers calling Messages received the `speed` parameter, together with `usage.speed`. The two names are easy to confuse: `speed` is the parameter, and `usage.speed` is the field under `usage`.

For administrators, 0.59.0 began returning a Console organization's usage-tier spend cap as a spend limit. Two conditions matter for code that reads it. The cap concerns Console organizations, and the spend limit that represents it is read-only. A PHP tool that lets an administrator work with spend limits should present this entry for viewing and leave out any edit control for it.

An app pinned to 0.58.0 therefore has the Managed Agents features named here, but it lacks `speed`, `usage.speed` and the read-only spend cap until it moves to 0.59.0 or later.